The default filtering thresholds in the scverse quality control guidelines, part of the single-cell-rna-qc skill in Anthropic's bio-research plugin, intentionally err on the side of keeping cells. Four reasons are given. Stringent filtering may remove rare but viable cell types. Some healthy cells naturally have extreme values. It is easier to filter more later than to recover lost cells. Modern normalization methods handle moderate variation in quality, so downstream steps remain robust.